**Q: Do I have to name the TRES invoice matching skill for it to start, or can I just describe what I want?**

Describing it is enough. The `tres-invoice-bill-matching` skill in the TRES Finance plugin for Claude Code is meant to trigger whenever you want to match, link, close, reconcile or sync an invoice or bill against a blockchain transaction, even without the word "skill". Its description lists phrases such as "match this invoice to a transaction", "set up this tx as AP", "match AP/AR" and "what bill does this tx pay", where AP and AR mean accounts payable and receivable. There is one limit: it should trigger only for explicit AP/AR matching or closing intent, so the request has to be about pairing a transaction with an invoice or bill.